**The brand example looks like little more than a list of colors and fonts. Why would Anthropic hold it up as a good skill?**

Those specifics are the main reason. Anthropic's November 19, 2025 article "How to create Skills" says the `brand-guidelines` skill is strong because it provides precise, actionable information that Claude doesn't inherently have. The article names three kinds: exact hex codes, font names and size thresholds. Examples in the skill include Orange `#d97757`, the Poppins font and the 24pt size at which heading styling begins. Anthropic also credits the skill's clear description, the field that determines when a skill activates, because it tells Claude both what the skill does and when to trigger it.